**The docx skill in the resume-generator demo**

The docx skill is a set of instructions for Claude stored at `resume-generator/.claude/skills/docx/SKILL.md` in Anthropic's GitHub repository anthropics/claude-agent-sdk-demos. It ships with the resume-generator demo, which researches a person through web search and produces a one-page resume as a `.docx` file. The skill's description covers creating, editing and analyzing Word documents, with support for tracked changes, comments, formatting preservation and text extraction. Its license field reads "Proprietary. LICENSE.txt has complete terms".